**Q: Our data team lead just wants to configure Claude for #data-eng in Slack and nothing else. Giving him broad admin rights seems like overkill. What's the lighter option?**

Make him a channel manager for #data-eng. In Claude Tag, a channel manager is a member of your Claude organization who can set up Claude in specific channels without the Owner role. The feature is available on the Enterprise plan, and you name channel managers one channel at a time, so a second channel would be a separate assignment.

That is the way to delegate one channel's setup. The **Claude Tag Admin** permission, also on Enterprise, is for delegating Claude Tag administration more broadly, such as editing settings across workspaces and channels.